**Q: With Zoom's `useSession` React hook, my understanding is that `isError` is only a true/false flag and the actual failure details come back in a different field. Have I got that right?**

Yes. The `useSession` hook in `@zoom/videosdk-react` returns four values, as listed in the Zoom plugin's React Hooks reference. Three are booleans: `isInSession` means you are currently in the session, `isLoading` means the session join is in progress, and `isError` means an error occurred. The fourth, `error`, is an Error object if there is one. Test the flag, then read the object:

```tsx
const { isInSession, isLoading, isError, error } = useSession(topic, token, userName);

if (isError) {
  return <div className="error">Error: {error?.message}</div>;
}
```